**Q: I'm new to open source and thinking about contributing to anthropics/claude-tag-plugins. What does the community actually commit to for people like me?**

In the claude-tag-plugins Code of Conduct, members, contributors and leaders pledge to make participation a harassment-free experience for everyone. Level of experience is one of the characteristics the pledge names. The full list is age, body size, visible or invisible disability, ethnicity, sex characteristics, gender identity and expression, level of experience, education, socio-economic status, nationality, personal appearance, race, religion, or sexual identity and orientation. The same people also pledge to act and interact in ways that contribute to an open, welcoming, diverse, inclusive and healthy community.